The proposal-tracking component is part of Zapier for Sales, a plugin on the Claude marketplace. Through Zapier, it sends and tracks proposals in PandaDoc and Docusign. Once the proposals are signed, it creates Stripe invoices, and it alerts the sales rep in Slack. The listing says it is for requests such as "send the proposal" or "contract status".